The `Beta` prefix in `BetaMessageContentAggregator` marks where the class belongs in the Claude API C# SDK: with streams from `client.Beta.Messages`. An aggregator collects streaming events as the application reads them, so that the SDK-built final message is available without a second pass, which would send a new request. `MessageContentAggregator` does this job for `client.Messages`, and `BetaMessageContentAggregator` takes its place when the stream comes from the beta client.